**Code review: a `/v1/chat/completions` error handler for linked billing**

The handler under review bills Claude API requests to customers' organizations through linked billing, a beta feature of Claude Platform OAuth. Its logic, in pseudocode:

```text
on refusal from /v1/chat/completions:
    code = body.error.details.error_code
    log(header "request-id")
    if status == 401 or status == 403:
        resend with the access token saved at the customer's first link
```

**The code lookup finds nothing.** This endpoint doesn't send the linked billing error code. Its `error.type` is `invalid_request_error`, and the error type, such as `billing_error`, appears in `error.code`. Match on HTTP status plus `error.code`. Expect ambiguity: both `402` errors look the same here, as do the `403` errors, so work through each cause that fits.

**The header is wrong for most refusals.** Chat completions returns the request ID in `x-request-id`. Keep reading `request-id` as well, though. A `401` for an access token arrives in the `/v1/messages` error form with the `request-id` header, whichever of the two endpoints was called.

**The log is too thin.** Record the whole `error.message` alongside the request ID for every refused request. A request refused before Claude starts a reply bills no one, neither you nor the customer.

**The saved token may be dead.** A connection is the record tying a customer's organization to your user profile, and an access token works only for the connection that issued it. After that connection ends, its token can draw a `403` (`user_profile_billing_not_authorized`) or a `401 authentication_error`. That holds even after the customer links again and the status reads `connected`. Store the new connection's access token and send that.